**Q: We call Claude through cloud providers as well as directly. Is prompt caching limited to Anthropic's own API, or still in beta elsewhere?**

Prompt caching, the feature that reuses a previously processed prompt prefix to cut cost and latency, has stable status on all of these platforms:

- Claude API
- Amazon Bedrock
- Amazon Bedrock (bedrock-runtime)
- Claude Platform on AWS
- Claude Models on Google Cloud (Anthropic managed)
- Claude Models on Google Cloud (Google managed)
- Microsoft Foundry

That covers Anthropic's direct API along with AWS, Google Cloud and Microsoft offerings. On Google Cloud, the stable status applies to both the Anthropic managed and the Google managed variants.